The TypeScript SDK's session tool runner, `client.beta.sessions.events.toolRunner`, covers part of the client work in a Claude Managed Agents session. It runs custom tool calls that are allowed, sends their results and reconnects. Tool confirmations are outside its scope, and so is showing the agent's messages. For that reason it is used beside an event loop that the developer writes, not in place of one.